**Access trouble on our Google Cloud project for Claude. Who gets the ticket?**

*Using Claude Models on Google Cloud (Anthropic managed). A teammate can't get access on the Google Cloud side. Anthropic or Google?*

Send it to Google Cloud Support at https://cloud.google.com/support. Anthropic runs the API in this offering, but Google Cloud handles access and billing for it, so Google's support team takes questions in three areas: your Google Cloud account, access, and billing. Your teammate's problem falls under access. A question about a charge or about the account would go to the same place. Anthropic Support is the contact for a different set of topics, namely Claude itself, including models, API errors, and rate limits.